**Decision Guide: Choosing a Lusha Capability in Claude by What You Already Have**

The Lusha plugin for Claude offers several ways to find B2B contacts and companies, and the right one depends on your starting point.

**You know the kind of person but no names.** Build a prospect list. People can be selected by title, seniority, department and location, and their companies narrowed by industry, headcount, revenue, technographics, funding and intent.

**You know the person.** Use the email finder and phone lookup. A LinkedIn URL, an email address, or a name with a company is the starting point for getting emails, direct dials and mobile numbers.

**You know the account.** Account research maps who the decision makers are and who sits on the buying committee at a target account.

**You have customers you already won.** Lookalike prospecting finds similar companies and contacts.

**You have leads and need priorities.** Lead scoring ranks contacts and companies against your ICP (ideal customer profile), sales history and live signals, and explains the reasoning for every score. Lusha's marketplace listing claims that inbound leads can be qualified in seconds this way.

Among the plugin's 24 listed tools, these 11 are the search and prospecting tools:

```
contacts_search               companies_search
prospecting_contact_search    prospecting_company_search
prospecting_contact_enrich    prospecting_company_enrich
prospecting_contact_filters   prospecting_company_filters
lookalike_contacts            lookalike_companies
decision_makers_search
```